# Self-test: Claude API Go SDK v2 and the removed one-value enums

Go SDK v2 uses Claude API version `2026-10-21`. In it, a required field with one possible value has a type from the `shared/constant` package instead of its own enum. These questions cover the beta Managed Agents types.

**1. True or false: `BetaManagedAgentsEventParamsOfUserDefineOutcome` was deleted.**

False. It remains, minus its `type_` argument. The same holds for `BetaManagedAgentsEventParamsOfUserToolConfirmation` and `BetaManagedAgentsDeploymentInitialEventParamsOfUserDefineOutcome`.

**2. A helper declares a parameter as `anthropic.BetaManagedAgentsAgentMessageEventType`. What replaces it?**

The new type of the field, `constant.AgentMessage`. Your own variables and struct fields follow the same rule. To get the value, call `constant.ValueOf[constant.AgentMessage]()`.

**3. Two v2 projects spell a roster constructor differently. Which is wrong?**

Possibly neither. Older v2 versions have `BetaManagedAgentsMultiagentRosterEntryParamsOfBetaManagedAgentsAdvisors`, while the latest has `BetaManagedAgentsMultiagentRosterEntryParamsOfBetaManagedAgentsAdvisor`. The agent constructor goes from `...OfBetaManagedAgentsAgents` to `...OfBetaManagedAgentsAgent` likewise. The union fields `OfBetaManagedAgentsAgent` and `OfBetaManagedAgentsAdvisor` match the new spelling. Neither constructor takes `type_` in v2.

**4. Can you replace every `OfContainers` with `OfContainer`?**

No. The rename applies to the beta unions in the latest version only. `MessageCreateParamsContainerUnion` keeps `OfContainers`.

**5. Which other renamed fields have no v2 constructor?**

In the latest spelling they are `OfBetaManagedAgentsMultiagentSelf` (formerly ending in `Selfs`), `OfBetaManagedAgentsAgentWithOverrides` (formerly ending in `Overridess`), and `OfBetaManagedAgentsModelConfigEffortBetaManagedAgentsEffortLevel` (formerly with `ModelConfigs` in the middle).

**6. The compiler reports `unknown field` on one of those names. What comes first?**

Try the other spelling, since your installed v2 version may be older or newer than the code assumes. An `undefined` error calls for the same check.